Shell commands on Opus 4.6 and Sonnet 4.6 stopped raising a prompt in one mode after Claude Desktop v6.28899.2, released 2026-11-19: the safety check from Auto mode made the decision instead. This held in third-party (3P) deployments on Foundry, Bedrock, Vertex AI or a Claude apps gateway. Administrators could restore the prompts with `autoModeEnabled` set to `false`, at the price of losing Auto mode for all models. The mode affected was Plan mode, which Claude can enter on its own.